For a university lab studying sign-language interpreting, research engineer Mei-Ling needs frames from one particular speaker in a Zoom session, at a size she chooses, delivered to her Linux program.

The Zoom Meeting SDK for Linux handles raw video through `IZoomSDKRenderer`. According to the Linux reference in the partner-built Zoom plugin (anthropics/knowledge-work-plugins), `setRawDataResolution(ZoomSDKResolution)` sets the resolution, `subscribe(uint32_t userId, ZoomSDKRawDataType)` subscribes to a user's video, and `unSubscribe()` unsubscribes. Each returns `SDKError`. `getResolution()` returns the `ZoomSDKResolution`, and `getSubscribeId()` returns the user ID as a `uint32_t`.

Five resolutions are listed: `ZoomSDKResolution_90P`, `_180P`, `_360P`, `_720P` and `_1080P`. With `videoHelper` as her renderer, Mei-Ling picks 720p and unsubscribes during cleanup:

```cpp
videoHelper->setRawDataResolution(ZoomSDKResolution_720P);

// during cleanup
if (videoHelper) videoHelper->unSubscribe();
```

Raw data access requires host or co-host status, recording permission from the host, or a recording token.